A network administrator at a manufacturer gets a ticket: engineers can't switch Claude Code to quicker responses, and the terminal blames company policy. The Claude admin swears nothing is turned off. The administrator remembers that the office proxy inspects encrypted traffic and serves its own block page for some hosts.

That proxy is a likely cause. Before offering fast mode (the high-speed option toggled with `/fast`) on the Anthropic API, Claude Code sends an availability check to `api.anthropic.com`. When a proxy intercepts the check and answers with its own page, such as a TLS-inspecting proxy returning an HTTP 200 block page, Claude Code reads that page as a response saying fast mode is disabled. It then shows "Fast mode has been disabled by your organization", although the organization has it enabled.

Setting `CLAUDE_CODE_SKIP_FAST_MODE_ORG_CHECK=1` skips the check entirely. `CLAUDE_CODE_SKIP_FAST_MODE_NETWORK_ERRORS` doesn't apply here.